A user tool confirmation is the event that resolves a paused tool call in Claude Managed Agents. PHP code (SDK 1.0.0+, beta namespace) builds it with `ManagedAgentsUserToolConfirmationEventParams::with()` and posts it through `events->send()`. The `approve()` function below is yours to write: it asks a person or applies your own rule, and it leads to `deny` when the run is unattended.

```php
$client->beta->sessions->events->send(
    $session->id,
    events: [
        ManagedAgentsUserToolConfirmationEventParams::with(
            result: approve($event) ? 'allow' : 'deny',
            toolUseID: $event->id,
        ),
    ],
);
```